The 1-3 AM local window is the range to avoid for a Claude Managed Agents scheduled deployment (beta header `managed-agents-2026-04-01`) whose runs must never be missed or duplicated. Such a deployment starts agent sessions from a cron schedule that follows the wall clock literally. During daylight saving transitions, times that don't exist are skipped and times that happen twice fire twice. Scheduling outside that window avoids both problems, and so does using UTC.